During a code review, Hannah, an application security engineer, finds an injection flaw in a third-party Model Context Protocol (MCP) server her team was evaluating. She expects the flaw to get the server delisted and plans to use its disappearance as the signal for teammates to avoid it.

That signal will not come from the official MCP Registry, which is in preview. Its moderation policy says it does not remove servers with security vulnerabilities. The registry's general stance is to remain open and leave moderation to subregistries, downstream registries like the GitHub MCP Registry that may set their own policies. Malware is handled differently and is removed whatever the intent. A vulnerable server can therefore stay listed, and Hannah should warn her team herself instead of reading a listing as proof that a server is free of flaws.